In the settings form of an interior-design research app, an admin types 25 into a box labeled "maximum dollars per run". The backend forwards `"25"` unchanged, and every run now has a cap of twenty-five cents.

The cause is the unit. In Claude Managed Agents (beta header `managed-agents-2026-04-01`), a `budget` is a hard cap on a session's list-priced spend, and its `amount` is an integer string counted in minor units, meaning cents. `"2500"` is $25.00, and `"500"` is $5.

The backend should multiply the dollar figure by 100 and send a whole number as a string:

```json
"budget": {
  "type": "limit",
  "max_list_cost": { "amount": "2500", "currency": "USD" }
}
```

Only `USD` is accepted. A session that already has the too-small budget can have it changed through a session update.